**Sessions that ended or began after the backup**

A session that ended after the backup must be archived once a self-hosted Claude Managed Agents database is restored, and one you deleted must be deleted again. The administrator does this alongside re-pausing agents, repeating forced stops, and redoing later changes like key revocations. Two groups then have data at risk: the sessions just archived and those newer than the backup. Both lose their files after sandboxes start, so copy out their `/workspace` contents while sandboxes are still held back.